**Q: How do I tell whether two tool calls can go out together?**

Check whether either call depends on the other. If they don't depend on each other, they are parallelizable.

The Claude Academy course "Claude with Amazon Bedrock" uses this prompt as its example: "What is March 12th, 2025 + 50 days? Also, what is March 12th, 2025 + 100 days?" Both calculations start from the same date, and neither needs the other's answer. Claude could therefore send back one assistant message with two separate tool use parts (tool requests), both for the `add_duration` tool, one for +50 days and one for +100 days.

"Could" matters here. Some versions of Claude often make such calls sequentially, and a batch tool that invokes several tools at once makes grouping much more likely.